**Q: We have a paying customer who barely uses the product and never shows up in our community. I think that silence should be treated as a warning. Does the Common Room plugin's guidance agree?**

It does. One of the interpretation principles in the signals guide for the Common Room plugin's account-research skill is "Absence of signals is a signal." The case it gives matches yours: minimal usage plus no community engagement at a paid account equals a risk indicator. Keep the conditions in view, because the guide states them together. The account is a paid one, its usage is minimal, and community engagement is missing. Quiet of that kind is something to flag in account research.